Anthropic's case study on Amazon Q in Connect, titled "Amazon Q in Connect transforms customer service for agents and customers with Claude," opens with a short profile of the customer. The industry is given as software, the company size as large, and the location as North America. The Anthropic product involved is the Claude Platform, and AWS is named as the partner.